# Before and After: Replacing "Keep It Simple" in a Claude Opus 4.5 System Prompt

**Before**

```text
Keep it simple.
```

A team running Claude Opus 4.5 as a coding agent relied on that single line and still received padded diffs. Claude Opus 4.5 and Claude Opus 4.6 both have a tendency to overengineer, which means creating extra files, adding needless abstractions, or building in flexibility that no one requested. Anthropic's advice for teams that see this is to add specific guidance that keeps solutions minimal.

**After** (excerpts from Anthropic's sample prompt)

```text
Avoid over-engineering. Only make changes that are directly requested or clearly
necessary. Keep solutions simple and focused:

- Defensive coding: Don't add error handling, fallbacks, or validation for scenarios
that can't happen. Trust internal code and framework guarantees. Only validate at system
boundaries (user input, external APIs).

- Abstractions: Don't create helpers, utilities, or abstractions for one-time
operations. Don't design for hypothetical future requirements. The right amount of
complexity is the minimum needed for the current task.
```

The complete sample has two more bullets. *Scope* rules out features, refactoring, and "improvements" that go past the request: fixing a bug does not call for tidying the code around it, and a simple feature does not need added configurability. *Documentation* keeps new docstrings, comments, and type annotations off code that Claude left unchanged, and reserves comments for logic that isn't self-evident.

**What changes on a ticket such as "add a Celsius option to the weather widget"**

- A pluggable unit-conversion framework is out, because it serves a hypothetical future need.
- A helper module for a conversion used once is out.
- Checking the value returned by the external weather API is allowed, since that is a system boundary.
- Re-checking that value in each internal function is out.
- Annotating the neighboring, untouched functions is out.